An agent that discovers halfway through a task that it needs a new tool faces a preserved-thinking problem, since earlier `thinking` blocks depend on an unedited conversation. Placing the tool's definition inside a message adds it in append-only fashion. Documentation for this approach covers Microsoft Foundry, the Claude API, Claude Models on Google Cloud (Anthropic managed) and Claude Platform on AWS. It is a beta, identified as `inline-tools-2026-09-15`.